Daily reports from S3 Inventory have to keep arriving once a customer-owned Amazon S3 bucket in Enterprise Frontier Safeguards (beta) on Claude Platform uses a different KMS key. With IAM roles made by your own tooling, the permission that enables delivery goes in the new key's policy and is granted to Amazon S3: `kms:GenerateDataKey`, the same grant the setup file's key policy makes. Once it's in place, set default encryption using the new key's ARN, choosing a key that meets the requirements for a bucket key in your-own-tooling setups.